**Q: How many businesses use QuickBooks through Claude? Do they come back?**

A: Anthropic gave two figures on December 8, 2026, the day it launched the QuickBooks in Claude plugin built in partnership with Intuit. More than 85,000 businesses had used QuickBooks in Claude, and Anthropic attributed that total to "organic discovery alone." Of those businesses, 80% were repeat users. Anthropic added that many were using QuickBooks in Claude to manage their business finances. Both numbers are Anthropic's own report and describe usage as of that date.